A pinned list, in beta, guards against one MCP connector failure on Claude Opus 5.6. Without it, a change to an MCP server's tools can fail the prefix check, which verifies that `tools`, the `system` prompt, and earlier messages haven't changed ahead of a thinking block that is sent back. By default, a failed check gives a "bound to a different conversation" 400 error. Pinning MCP tool lists is one of the steps in preparing Messages API code for this model.